**Do update, archive and delete all fail the same way when a workflow run is still open?**

They don't, and the difference matters in Claude Managed Agents (beta). Calling `sessions.update()` on the session's `agent` is predictable: while any dynamic workflow run is open, paused or not, it returns 400 with `workflow_run_open`.

Archive and delete are not predictable. The server might refuse with a 400, where `error.details.error_code` can be `"workflow_run_open"`, regardless of the status the session reports. It might also accept the request and end the run. You can't count on the refusal as a safety net, so hold off on archiving or deleting as long as you still want what a run is producing.